**The Zoom Video SDK object tree on Windows supposedly has five levels. When do I use each one?**

The Zoom plugin's singleton hierarchy guide for the Windows Video SDK gives each level of the tree a purpose and an example call:

- **Level 1:** after SDK init, to control your own streams, as in `sdk->getVideoHelper()->startVideo()`.
- **Level 2:** after joining a session, to get session info, as in `sdk->getSessionInfo()->getMyself()`.
- **Level 3:** to get user objects, as in `session->getRemoteUsers()`.
- **Level 4:** to subscribe to video or share, as in `user->GetVideoCanvas()->subscribeWithView()`.
- **Level 5:** to receive raw frames, as in `pipe->subscribe(res, myDelegate)`.

Here `sdk` is the root `IZoomVideoSDK` object, and each deeper object is obtained from one above it.